To detect screen sharing in a Zoom Windows Meeting SDK application, a developer needs the callback that reports a sharing status together with a user ID. According to the architecture guide shipped with the Zoom plugin in anthropics/knowledge-work-plugins, this callback is the pure virtual method shown here:

```cpp
virtual void onSharingStatus(SharingStatus status, unsigned int userId) = 0;
```

It belongs to the event interface `IMeetingShareCtrlEvent`, and the header file to read for it is `meeting_sharing_interface.h`.